**Q: Our Claude add-in for Office already pulls gateway credentials from a bootstrap endpoint. I assume that keeps working after I turn on sign-in in the Enterprise Admin Console?**

It doesn't for members who sign in to the organization. If Claude for Microsoft 365 gets gateway or Foundry credentials from Microsoft Entra ID or a bootstrap endpoint, those members stop using that setup once they sign in.

Set up Microsoft sign-in first if you can. It lets the add-in connect with the work account signed in to Office and renew the token itself. If you can't set it up, or if members use Excel, PowerPoint, or Word on the web, keep your existing setup and leave sign-in off. With sign-in on, those members may need a token or key that doesn't renew.